An astronomy club's stargazing assistant should draw its answers from a few observatory and space-agency sites. So far the developer has pleaded for this in the system prompt, and the agent on the club's self-hosted Claude Managed Agents server can still open any page.

The server setting `web_tools.allowed_domains` makes it a real limit. It restricts every agent on the server to the listed domains and their subdomains, so listing an observatory's main domain also covers its subdomains. The developer adds the setting and applies the change. Adding it turns on the `web_search` and `web_fetch` tools if they were off, and it can't be combined with `web_tools.blocked_domains`.

The list controls what agents read, and it doesn't limit search queries. A member's question about a comet can still become a query that goes to the inference provider's search service.